**Seeing which workspaces are on a telemetry destination's list**

To find out which workspaces a telemetry destination has on its workspace list, send a GET request to `/v1/organizations/telemetry_destinations/{destination_id}/workspaces`, putting the destination's `tdst_...` ID in the path. Results are ordered from the most recent entry to the oldest. The Claude API names this operation List Telemetry Destination Workspaces. Expect nothing in the page when the destination's `workspaces.type` is `all`, since that kind of destination keeps no list.